**Q: I'm new to all this and want to build on Claude Managed Agents from C#. Did everything arrive in one SDK release, or do I need to watch versions for memory and webhooks?**

The features arrived in stages, so versions matter. The Anthropic C# SDK added support for Claude Managed Agents in version 12.13.0 on 2026-04-08. Memory came next: version 12.17.0 (2026-04-23) added Managed Agents Memory, which was in public beta at that release. Version 12.20.0 (2026-05-06) then added Managed Agents multiagents, outcomes, webhooks and vault validation.

For a project that needs both memory and webhooks, 12.20.0 is the first C# release that came after both additions. A project on 12.13.0 has the initial Managed Agents support but predates all of these later features.